The founder of a small test-prep company needs a model to write practice questions, and she worries they will come out wrong, too easy or repetitive. She looks for how another education product made the choice.

Notability, the note-taking app, faced that decision when building its study layer, Notability Learn, and the difference between models showed up in the quiz questions. Marc Provost, Notability's Chief Product Officer, said: "Claude performed much better than other models, for example, on generating questions that were accurate, challenging, and varied."

Summarizing counted just as much, because Learn also condenses long, complex material on a student's behalf. On that point Provost said, "Claude's ability to synthesize information is unmatched, enabling Notability to automatically take notes without missing a beat." These are Notability's own assessments of Claude, from Anthropic's customer story about the company.